**The Replace shared projects prompt in Claude Desktop (Claude for Government)**

The docs page Replace shared projects supplies a prompt that starts turning a shared Claude for Government Web project into a skill. The person who created the project is the one who uses it. Beforehand, that person imports the project into Claude Desktop, accepts its instructions, and makes its files readable, following steps given on the same page. They then open the project, paste the prompt into the message box, attach any files that teammates added to the project, and send it.